**Why can't a Viewer list encryption keys?**

*I thought Claude Viewer had every get and list permission. On Claude Models on Google Cloud (Anthropic managed), listing external keys still fails for that role. Bug?*

That is expected behavior. `roles/claude.viewer` has the `get` and `list` permissions on workspace resources, while encryption key registrations belong to your organization. They are managed with five permissions on routes under `/v1/organizations/external_keys`: `externalKeys.create`, `externalKeys.get`, `externalKeys.list`, `externalKeys.update` and `externalKeys.delete`.

`roles/claude.admin` is the sole predefined role that contains them. Neither `roles/claude.viewer` nor `roles/claude.user` can touch these routes, reads included, so `GET /v1/organizations/external_keys` and `GET /v1/organizations/external_keys/{external_key_id}` return HTTP 403 for a caller with only those roles.